**`/status` as the first troubleshooting step**

`/status` is a Claude Code command that reports the resolved provider, meaning the service that requests are actually sent to. For Claude Platform on AWS, the Anthropic-operated Claude API with AWS authentication, it also shows any workspace ID, region, base URL override and auth-skip setting that was explicitly configured. Running it is the fastest way to confirm that Claude Code is targeting Claude Platform on AWS at all.